A newsroom's fact-checking bot thinks at the start of its turn, fires off several archive searches, and never shows any reasoning between them. It runs on Claude Haiku 4.5, with Claude Opus 4.5 handling the harder stories, both through the Messages API on the Claude API.

These two models are the exception. Interleaved thinking, which is reasoning between tool calls, is in beta for Claude Opus 4.5 and Claude Haiku 4.5. They interleave only when the request combines two things: extended thinking, which is deprecated, and this beta header:

```text
interleaved-thinking-2025-05-14
```

One without the other is not enough. The developer can add both, accepting a deprecated mode and a beta. Alternatively, the bot can move to models such as Claude Haiku 5.5 and Claude Opus 5.6, where the feature is available and on by default as part of adaptive thinking.